**Q: My agent is partway through a long shell command and the user wants it to change direction. How do I send that from the TypeScript Agent SDK without losing the command?**

Send an `SDKUserMessage` during the turn with `priority: "now"`, a `uuid` and a human `origin`:

```typescript
import { randomUUID } from "node:crypto";

const message: SDKUserMessage = {
  type: "user",
  message: { role: "user", content: "Skip the integration tests and summarize what you have so far" },
  parent_tool_use_id: null,
  uuid: randomUUID(),
  priority: "now",
  origin: { kind: "human" },
};
```

On Claude Code v2.1.286 or later, that combination moves the running shell command to the background, and Claude reads the new instruction in the same turn. Keep all three fields: a `'now'` message that lacks `origin: { kind: "human" }` makes Claude Code interrupt the turn instead.